Where should a human sign-off on a tool call live in a Go program that uses the Claude API? The answer depends on what the program is built on. A need for approval before a tool runs is one of the reasons to choose a manual loop, in which the developer's code executes each tool. A program that is already on the SDK's beta tool runner, which automates that loop, has another option: it can gate the approval in the tool's handler.